`web_fetch.url_sources.client_tool_results.only.tools` is a read-only list in the Anthropic Terraform provider's `anthropic_beta_bedrock_agent` data source, representing a Managed Agents agent on Amazon Bedrock. Its entries are the custom tools whose results contribute URLs that the web_fetch tool may fetch. It contains between 1 and 128 entries, and every entry has a different name. An empty list is rejected; "none" is the way to allow no tool's results.